**One trivia game, several languages, and missing answers in traces**

A pub-trivia company generates questions from a Rust service and host banter from a Go service, both streaming from Claude. The team wants the streamed text in its traces so that it can review odd questions later.

Anthropic SDK tracing records prompts and responses in content mode (`ANTHROPIC_OPEN_TELEMETRY_TRACES_CONTENT_MODE=content`; the default is `metadata_only`). For a stream, the `anthropic.messages.create` span holds the model response only when the code reads it with one of these methods:

| Language | Method |
| --- | --- |
| Go | `Messages.NewStreaming()` |
| Java | `messages().createStreaming()` |
| C# | `Messages.CreateStreaming()` |
| PHP | `messages->createStream()` |
| Rust | `create_stream(params).accumulate()` |

The general form, used in Python, is `messages.stream()`. The Rust service needs the whole expression, including `.accumulate()`, and the Go service needs `Messages.NewStreaming()`.